# Annotated Listing: The Waiting Loop for a Message Batch in Rust

The Claude API's Message Batches API accepts a group of requests, called a Message Batch, and processes them over a period that can reach 24 hours. The listing below shows how a program using the Anthropic Rust SDK waits for one. It assumes an SDK `client` and a prepared collection of batch entries named `requests`.

```rust
use anthropic::types::messages::batches::MessageBatchProcessingStatus;

let batches = client.messages().batches();
let mut batch = batches.create(requests).await?;                        // (1)
println!("Created {}", batch.id);                                       // (2)

while batch.processing_status != MessageBatchProcessingStatus::Ended {  // (3)
    tokio::time::sleep(std::time::Duration::from_secs(60)).await;       // (4)
    batch = batches.retrieve(&batch.id).await?;                         // (5)
}
```

1. The binding is `mut` because line 5 replaces its value on every pass.
2. The id should be stored at this point, before any waiting begins. With up to 24 hours ahead, the program needs a lasting record of it, since `batches.retrieve`, `batches.results` and `batches.cancel` all take this id.
3. A batch is finished once `processing_status` equals `MessageBatchProcessingStatus::Ended`. Any other value keeps the loop running.
4. The pause makes the program check once a minute. It depends on Tokio's `time` feature, which is added with `cargo add tokio --features time`.
5. `retrieve` fetches the batch's current state, giving the loop condition a new status to test.

A program that no longer wants the batch can stop it through the same `batches` handle:

```rust
batches.cancel(&batch.id).await?;
```